**Incident review (hypothetical): a key rotation breaks Claude Platform OAuth authentication**

*Setting.* A team authenticates its app to `auth.claude.com` with client assertions, which are JWTs from its identity provider. The integration uses Claude Platform OAuth, currently in beta.

*What happened.* The team published a new signing key in the provider's JWKS (JSON Web Key Set) and left out its `kid`. Assertions signed with the old, correctly labeled key stopped working as well.

*Cause.* Claude Platform OAuth requires a `kid` on every signing key. A single key without one makes the whole set unusable, not just that key.

*Second failure.* After adding the `kid`, the team declared `alg` as `RS256` on the new key while the provider signed with `PS256`. Both algorithms are permitted, but a key that declares an `alg` must declare the one that actually signed the assertion. The assertion header's `kid` must also name a key that is in the JWKS.

*Rejected shortcut.* An engineer suggested signing with `HS256` until the keys were repaired. `auth.claude.com` refuses the HMAC algorithms (`HS256`, `HS384`, `HS512`) and `none`. It allows only the Workload Identity Federation list: `RS256`, `RS384`, `RS512`, `ES256`, `ES384`, `ES512`, `PS256`, `PS384` and `PS512`.

*Side finding.* Staging workloads got their JWTs from the same provider, and the app's subject pattern matched their subjects. Since `auth.claude.com` takes any JWT from the provider that satisfies the subject pattern and claim conditions, those tokens could serve as client assertions.

*Actions.*

1. Check each key for a `kid` and a correct `alg` before publishing.
2. Narrow the subject pattern and claim conditions in the app's client authentication settings to the production back end.